**Q: I'm new to administering Claude Enterprise. If someone has a personal limit and their group has a shared budget, which one does a request come out of?**

Both. With a pooled group budget (the shared monthly amount for a group, in beta for Claude Enterprise plan organizations), every request counts against the user's own monthly spend limit and against the group's pooled budget.

That gives two ways for a user to be stopped. Their own monthly limit can run out, even though the pool still has money in it. Or every pooled budget they can use can be used up, even though their personal limit has room. For a user in several groups with pooled budgets, the second condition means all of those pools, not just one.